**Q: Our team runs Claude Code through Amazon Bedrock. I've always told people that Claude can't start a code review by itself on our setup and that someone has to type `/code-review`. Is that still right?**

That advice is out of date. Claude Code 2.1.246 (August 25, 2026) changed `/code-review` so that Claude can also start it on its own on Bedrock. The same change covered Vertex AI and Foundry, sessions that go through the Claude apps gateway, and sessions where telemetry or non-essential traffic is disabled. In each of those setups, a review no longer has to begin with a person entering the command. Run `claude --version` on your team's machines to confirm that they are on 2.1.246 or later.